TLS certificate validation failures are mostly not retried by Claude Code. Causes such as a TLS-inspecting proxy, a missing `NODE_EXTRA_CA_CERTS` bundle or an expired certificate are reported on the first attempt, so the certificate setup can be fixed right away. Transient TLS conditions, such as a handshake timeout, are still retried. Before v2.1.199, Claude Code used its full retry budget on certificate failures before showing the error.